When an app needs to show or hide just the chat, the users list, the settings or the controls in Zoom's pre-built video UI, it calls one of four paired methods and passes a container. Hiding everything at once takes a single call with no argument, `hideAllComponents()`. These visibility methods belong to the Zoom Video SDK UI Toolkit and appear in the Zoom plugin of Anthropic's knowledge-work-plugins repository.

```javascript
uitoolkit.showChatComponent(container);
uitoolkit.hideChatComponent(container);
uitoolkit.showUsersComponent(container);
uitoolkit.hideUsersComponent(container);
uitoolkit.showSettingsComponent(container);
uitoolkit.hideSettingsComponent(container);
uitoolkit.showControlsComponent(container);
uitoolkit.hideControlsComponent(container);

uitoolkit.hideAllComponents();
```